**The `depth` input of `read_page`**

`depth` is an input of `read_page`, the tool in the Claude Messages API's browser toolset that returns a page's accessibility tree. It is a number that sets the maximum depth of the returned tree. The default is 15, and the smallest permitted value is 1. The field is optional and may be null.

```
depth: optional number or null
  Maximum tree depth. Default 15.
  minimum: 1
```